**Worked example: finding a past meeting, then rescheduling the follow-up**

A developer wants an assistant to find the meeting where a launch date was discussed and then move next week's follow-up meeting. She is using the partner-built Zoom plugin for Claude from the anthropics/knowledge-work-plugins repository, whose zoom-mcp skill covers Zoom's hosted Model Context Protocol (MCP) server.

She does not remember the meeting's title. The tool `search_meetings` still suits the job, because the skill describes it as a semantic retrieval path over meeting content, recap-linked assets and recording-linked artifacts, and not just a title filter.

Before relying on it, she checks the prerequisites. Useful semantic retrieval and recap-linked content depend on Zoom AI Companion features such as Smart Recording and Meeting Summary. Those features are no substitute for the required OAuth scopes, so she confirms the scopes separately.

Next she considers the two useful result families. Recap-oriented results bring AI summaries and linked assets, while recording-oriented results are for retrieving content after a meeting. She has an older example response on hand, but she does not copy its field names into her parser. Following the skill's advice, she validates the shape of the live response from the server.

The rescheduling takes a different route. Updating a meeting belongs to deterministic meeting CRUD (create, read, update, delete), and the zoom-mcp skill says not to assume that such operations exist on the current Zoom MCP surface. She turns to the plugin's REST API skill for that part.